Before wiring Claude into a board-game rules assistant, a developer wants the smallest Python script that calls the model through his AWS account and has the answer computed only in US data centers. On Claude Platform on AWS, the Python SDK's `AnthropicAWS` client and the `inference_geo` argument do this:

```python
from anthropic import AnthropicAWS

client = AnthropicAWS()
message = client.messages.create(
    model="claude-opus-5-6",
    max_tokens=1024,
    inference_geo="us",
    messages=[{"role": "user", "content": "Hello!"}],
)
print(message)
```

The client reads `AWS_REGION` and `ANTHROPIC_AWS_WORKSPACE_ID` from the environment. Setting `inference_geo="us"` keeps inference within US data centers at a 1.1x pricing multiplier. The argument works on Claude 4.6 and later models only, so Claude Opus 5.6 accepts it and an earlier model returns a 400 error. An organization with a Zero Data Retention (ZDR) arrangement should check that the arrangement applies to Claude Opus 5.6 before calling that model.